The head of seller tools at a marketplace wants one assistant that helps merchants with sales questions, stock, prices and campaigns. She needs a sensible way to divide its instructions without building several separate assistants.

The merchant agent in Anthropic's anthropics/commerce-agents reference implementation shows one division. Anthropic's guide to commerce agents, dated September 2, 2026, says it splits instructions between system prompt and skills the same way the shopping agent does, and it has five skills, one per operational domain:

- `performance-insights`
- `catalog-listings`
- `inventory-operations`
- `pricing-promotions`
- `marketing-campaigns`

Skills are instructions that load into the main agent, which already holds the entire conversation history. The guide favors them because they give per-domain modularity without the lost state, extra tokens and added latency of handing work to subagents.